**Fetch once, then pin: a Python pattern**

To stop the API from re-querying a remote Model Context Protocol (MCP) server, fetch its tools once and send them back inside the toolset. With the MCP connector's `mcp-client-2026-09-15` beta, an unpinned request returns an `mcp_tool_listing` block, and a pinned request returns none. Both requests go through the Python SDK's `client.beta.messages.create`.

```python
import anthropic

client = anthropic.Anthropic()
mcp_servers = [{
    "type": "url",
    "url": "https://example-server.modelcontextprotocol.io/sse",
    "name": "example-mcp",
    "authorization_token": "YOUR_TOKEN",
}]

def ask(toolset):
    return client.beta.messages.create(
        model="claude-opus-5-6",
        max_tokens=1024,
        betas=["mcp-client-2026-09-15"],
        mcp_servers=mcp_servers,
        tools=[toolset],
        messages=[{"role": "user", "content": "Which tools can you use?"}],
    )

unpinned = {"type": "mcp_toolset", "mcp_server_name": "example-mcp"}
first = ask(unpinned)
listing = next(block for block in first.content if block.type == "mcp_tool_listing")

pinned = {
    **unpinned,
    "tools": [
        {
            "name": tool.name,
            "description": tool.description,
            "input_schema": tool.input_schema,
        }
        for tool in listing.tools
    ],
}
second = ask(pinned)
print([block.type for block in second.content])
```